Photo-library cleanup in a web gallery calls for several gestures: extend a selection with a key held, open an item's menu, and highlight a whole caption. A wedding photographer's automation developer had implemented only a plain click.

Claude's browser use tool (`browser_toolset_20260801`) defines five click members: `left_click`, `right_click`, `middle_click`, `double_click` and `triple_click`. Each takes a `target` (a coordinate or a referenced element) and an optional `modifiers` value, which is a chord held down during the click, such as `"shift"` or `"ctrl+shift"`.

`double_click` and `triple_click` both use the left button. A triple click typically selects a line or paragraph, which fits the caption. The developer's application performs each click in its own browser and returns a `text` block with a short acknowledgment like `Clicked element ref_2.`, optionally alongside a screenshot taken afterward.